**Q: I always thought `read_only` on a Claude Tag domain entry meant somebody had locked it on purpose. Is that what's going on?**

The flag reflects the entry's settings. In the Claude Tag API (beta, Claude Enterprise organizations only), a domain entry is read-only if it has a setting that the API can't set. Examples include:

- A condition, an extra test on the request in Common Expression Language (CEL), which appears in `match.condition`.
- Its own priority, which changes its place in the order of precedence that Agent Proxy uses to check entries. The API doesn't show this priority.
- An approval requirement.

These are examples, so other such settings can have the same effect. You can still read these entries, but updating or deleting one returns `400` with `domain_read_only`.